Kenji's support-ticket tool sends MongoDB two queries, one by meaning and one by keyword, and then stitches the two lists together with merging code he wrote himself. He would rather get one ranked list from one call.

Hybrid search does that. The Claude Cookbook's MongoDB Atlas example for Claude Managed Agents provides `build_rank_fusion_pipeline`, a Python builder around MongoDB's `$rankFusion` stage, which requires MongoDB 8.0 or later. The stage runs both input pipelines, a vector one (`$vectorSearch`) and a full-text one (`$search`), on the server and combines them by reciprocal rank into a single result set. There is no client-side merging and no second round-trip. The builder takes a query vector, a text query and the number of results `k`; `query_doc` below is a stored document.

```python
qvec, query = query_doc["embedding"], "structuring: cash deposit just under the threshold"
hits = list(coll.aggregate(build_rank_fusion_pipeline(qvec, query, k=3)))
```